Tom coordinates volunteers for a food bank and plans to ask for a page of charts, but he is unsure what to prepare first. The `/build-dashboard` skill, part of the `data` plugin in Anthropic's anthropics/knowledge-work-plugins repository, has Claude determine five requirements before building anything. The purpose is one of executive overview, operational monitoring, deep-dive analysis or team reporting. The audience is who will use the dashboard. The key metrics are the numbers that matter most. The dimensions are the fields that users should be able to filter or slice by. The data source is a live query, pasted data, a CSV file or sample data. Tom can cover all five in his request: team reporting, for the shift leads, showing hours and meals packed, filtered by site, from a CSV file.